`output_tokens_details` is a field of the `MessageDeltaUsage` object in the Claude Messages API. It holds an `OutputTokensDetails` object or null, and it breaks output tokens down by category. The breakdown is read-only and exists for observability, for example to show how many billed output tokens were spent on internal reasoning that may have been summarized before being returned. Billing relies on `output_tokens`, which stays the inclusive, authoritative total.

```
output_tokens: number
output_tokens_details: OutputTokensDetails or null
```